Printing Claude's answer after it uses a Python custom tool means iterating over the messages of a Claude Agent SDK run and picking out the successful result. The check combines `isinstance(message, ResultMessage)` with `message.subtype == "success"`, and the text to print is `message.result`. The messages come from `query`, which is configured by `ClaudeAgentOptions` with the tool's server and its fully qualified name. This code belongs inside an async function, with `weather_server` already built around a `get_temperature` tool:

```python
from claude_agent_sdk import query, ClaudeAgentOptions, ResultMessage

options = ClaudeAgentOptions(
    mcp_servers={"weather": weather_server},
    allowed_tools=["mcp__weather__get_temperature"],
)

async for message in query(
    prompt="What's the temperature in San Francisco?",
    options=options,
):
    if isinstance(message, ResultMessage) and message.subtype == "success":
        print(message.result)
```